A workflow agent, forked skill, slash command or resumed background agent in Claude Code can request a particular subagent model, and when that model is restricted the parent model runs in its place. Users are told about this substitution through a warning, which was introduced in Claude Code version 2.1.223.